A prototype passed around by email falls out of date. Claude Cowork avoids this by giving reviewers and test participants one shared link, which is refreshed by running the prototype-building skill again or putting it on a schedule. The feature is publishing as an artifact, and it is requested in plain language, optionally with a visible version marker:

```
Publish that prototype as an artifact. Add a small "v2, v3" version stamp in the corner.
```